`actor`, `id`, `created_at`, `organization_id` and `organization_uuid` are fields shared by the platform agent deployment and agent session activities that the Claude API returns from `GET /v1/compliance/activities`. Only `actor` is required among them; it is one of several actor types, including `APIActor`, `UserActor` and `UnauthenticatedUserActor`. The `id` and `created_at` fields are optional strings. The `organization_id` and `organization_uuid` fields are optional strings too, and either of them can also be null.